A budget in Claude that looks roomier than it should may be missing a bank, since spending totals skip any bank for as long as Claude can't read it. Two other causes of mismatched numbers are balances that lag by a day or two and double counting of an account reached through two logins. Claude can also simply be wrong, which makes bank statements or the bank's app the place to verify anything important. These cautions apply to Personal Finance, the US-only beta for Pro, Max, and Ultra plans.